# Pull request description: extending our Claude login

**Summary.** Our website already redirects new users to `https://auth.claude.com/oauth/authorize` through Sign in with Claude. This change covers four requests from the roadmap, all of which touch Step 1, the redirect that sends a user to Claude to sign in and approve the app.

**Changes**

1. *Account settings: "Add Claude as a login."* These users are already logged in to our product, and for that case the sign-in has to start from a form. The earlier mockup used a link, which has been replaced.
2. *New ID tokens after sign-in.* We expect to need a new ID token later, so Step 1 now asks for a refresh token.
3. *Authorization URL values.* We want the values in the URL kept out of the browser, so the back end now sends a pushed authorization request. The cost is an added request from our back end.
4. *Command-line tool.* The CLI waits for the sign-in's result. Any app that waits this way, whether desktop, mobile, or CLI, must complete the sign-in on the device that runs it. If it doesn't, someone else can be signed in as our user. Reviewers, please look hardest at this item.

**Risk.** Sign in with Claude is a Beta Service, meaning prerelease software, and it might not be suitable for production use. Endpoints, parameters, and behavior can change while the beta lasts, so these code paths may need revisiting. It is provided under our agreement with Anthropic (for example, the Commercial Terms of Service) and the Service Specific Terms.